# Monitoring checklist for pooled group budgets on Claude Enterprise plans

Pooled group budgets are in beta for Claude Enterprise organizations. Each one is a shared monthly amount that a group's members draw from, and admins have three signals for tracking it.

**1. The Pooled budget column.** Open Organization settings > Usage and select the "By group/tier" tab. For each group, the column lists the pooled budget and how much of it has been used this month. The bar is amber from 75% and red from 90%. Groups without a pooled budget show a dash.

**2. Emails and home page notices.** Alerts use different thresholds from the bar colors: 50%, 75%, 95%, and 100% of the monthly amount. At each one, an email goes to everyone with the Billing permission, and the admin home page shows a notice for the group. "View group" in the notice opens the group's row. Dismiss the notice after acting on it.

**3. Review requests.** A user who reaches their own monthly spend limit, or who has used up every pooled budget available to them, gets a "Request more" button in the message box. Those requests appear under Review requests, and their number helps show whether the amounts are right.

**Reading the signals**

- A pool that is 75% used before the 20th of the month is a candidate for a 50% increase.
- Repeated requests for more call for a higher member monthly limit, the per-person limit that applies alongside the pool.

Budgets can be changed by Primary Owners, Owners, and custom roles whose Billing permission is set to "Can manage."